**One of our teams calls Claude through Microsoft Foundry and another through Google Cloud. Can both build agents that think during tool calls, or is that limited to the direct API?**

Both can. Thinking with tool use, where Claude reasons in thinking blocks during a tool loop, has stable status on every one of these platforms:

- Claude API
- Amazon Bedrock
- Amazon Bedrock (bedrock-runtime)
- Claude Platform on AWS
- Claude Models on Google Cloud (Anthropic managed)
- Claude Models on Google Cloud (Google managed)
- Microsoft Foundry

It doesn't matter which of the two Google Cloud offerings your second team uses, since both are included. The feature is also eligible for zero data retention (ZDR), with one caveat: restrictions apply to Covered Models.